**Can I write `MON` or use `L` for the last day of the month when Claude Code schedules a task in my session?**

No. `CronCreate`, the tool Claude uses to schedule session-scoped tasks in Claude Code, doesn't support name aliases such as `MON` or `JAN`, nor extended syntax like `L`, `W` and `?`. It takes standard 5-field cron expressions in this order:

```text
minute hour day-of-month month day-of-week
```

Every field accepts the same five forms: a wildcard (`*`), a single value (`5`), a step (`*/15`), a range (`1-5`) and a comma-separated list (`1,15,30`). Use numbers where you would have used names; weekdays at 9am local time, for example, are `0 9 * * 1-5`.